**My Kubernetes egress policy only matches pods labeled `egress: agent-proxy`. What about a Claude Code runner pod that misses the label?**

Block it with a default-deny NetworkPolicy. When you switch self-hosted runners to the egress rule for the self-hosted Agent Proxy (public beta), apply this from a shell with cluster access:

```yaml
apiVersion: networking.k8s.io/v1
kind: NetworkPolicy
metadata:
  name: claude-runner-default-deny
  namespace: claude-runners
spec:
  podSelector: {}
  policyTypes: [Ingress, Egress]
```

Clear the namespace first. Move the orchestrator, a proxy pod and any other workloads out of `claude-runners`, because this policy cuts them off from DNS, the Kubernetes API and the Anthropic API. Outside Kubernetes, skip this step.